A novelist opens Claude on a new laptop and sees that her account is on the free plan, even though she has been paying for Claude Max on the web for months.

When a paid Pro, Max, or Ultra plan isn't reflected in an account, there are two things to check.

The first is the email address. She may have logged in with a different email than the one behind her paid account, so she should try signing in with any alternative emails she might have used to create it.

The second is the payment. Her payment method may have failed, causing the account to be downgraded. To check, she goes to Settings > Billing, confirms her recent payment status, and updates her payment method or billing details if needed.